The review role's `sts:SourceIdentity` list has three entries in the Enterprise Frontier Safeguards (EFS) template for a customer-held Amazon S3 bucket on Claude Platform. Anthropic uses the source identity to name each session's job, and CloudTrail records it. `anthropic-efs-review-cases` and `anthropic-efs-review-responses` each hold all of the role's grants other than removal, and neither can delete. `anthropic-efs-review-removal` has just two S3 actions: listing versions and permanently deleting review cases, summaries and notices.

```yaml
sts:SourceIdentity: [anthropic-efs-review-cases, anthropic-efs-review-responses, anthropic-efs-review-removal]
```